**Q: My `tool.check` hook only rewords a denial to be friendlier; it doesn't allow anything. So why does Claude Code show `(allowModsToOverrideDenyRules)`?**

Rewording counts too. A message from Claude Code's built-in guard that contains `(allowModsToOverrideDenyRules)` means a hook in your mod, such as `tool.check`, tried to loosen or reword the decision the message names. The guard keeps that decision, so your version doesn't take effect.

Change the hook so it returns what `await next(e)` gives it, or a stricter decision:

```js
return await next(e);
```

In an interactive session, the message shows up in both the transcript and the debug log. In a non-interactive `claude -p` run, it goes to the debug log, so check there when your hook's change seems to be ignored.